**A second click on "bigger" changes nothing**

Hana's floor-plan viewer already sits in the panel next to the Claude conversation. She added a "make it even bigger" button, expecting the plan to fill the whole chat area. The call reports success, but the plan stays in the panel.

This is the expected result for an MCP App view, meaning one rendered instance of the app's UI in Claude on the web or in Claude Desktop. Claude uses the display mode `fullscreen` both for the side panel and for full screen. When a view that is already in the side panel calls `requestDisplayMode` with `fullscreen`, the returned `mode` is `fullscreen` and the view stays in the side panel.

Hana hides the button in that state, using the MCP Apps SDK in TypeScript:

```ts
const context = app.getHostContext();
expandButton.hidden = context?.displayMode === "fullscreen";
```